To stop all analytics requests from Claude's connection to the LGM sales outreach platform, a user has a choice of two controls: setting `LGM_DISABLE_TELEMETRY=true`, or switching on the toggle labelled "Disable usage analytics". If neither is applied, analytics stay on, because they are opt-out. Both controls are documented in the Claude marketplace listing for the La Growth Machine extension.